**`tool_result` text for memory commands**

A `tool_result` block carries your application's answer to a Claude API memory tool command, and Claude reads whatever text is inside it. For that reason the published behaviors and return strings, such as "Here's the content of {path} with line numbers:" for a file `view`, are recommendations. Your client-side handler may word its replies differently when the application calls for it. Handling every command remains mandatory.